**A home-grown header name**

For years, Sana's weather-data API has expected its key in a header that she named herself, `x-skywatch-secret`. Now she is wrapping the API in a remote MCP server so that farmers can add it to Claude as a custom connector with a static credential, an API key or bearer token that Claude sends on every call.

The server should read that credential from a request header, and the header's name matters. Standard authentication header names such as `authorization`, `x-api-key` and `x-auth-token` work for every connector. A different name needs Anthropic's approval, which a developer asks for first at `mcp-review@anthropic.com`.

Sana can write to that address about `x-skywatch-secret`, or she can skip the approval by reading a standard header:

```http
x-api-key: YOUR_KEY
```